**Which edits to a Claude Tag credential force me to fetch the secret out of my vault again?**

Two kinds do in the Claude Tag API (beta, Claude Enterprise organizations only): edits that let the credential match requests it didn't match before, such as adding or replacing a host, and edits to an `auth` setting, such as `scope` or `token_endpoint`. Without the secret, these return `400` with `credential_auth_required`. The secret to put in `auth` depends on the type:

| Type | Send |
| --- | --- |
| `bearer` | `headers`, every header with its value |
| `basic` | `username` and `password` |
| `gcp_service_account_key` | `key` |
| `oauth2_jwt_bearer` | `private_key` |

Whatever you send overwrites the stored secret.